**Moving the key back to `x-api-key` in the Anthropic Ruby SDK**

*I need the Ruby client to keep using `x-api-key` for our gateway. Should I rewrite the header on every outgoing request?*

Rewrite only the requests that carry the key. The Ruby SDK for Claude API version `2026-10-21` sends it as `Authorization: Bearer`, and this middleware lambda swaps it:

```ruby
send_x_api_key = lambda do |req, nxt|
  next nxt.call(req) unless req.headers["authorization"] == "Bearer #{api_key}"
  nxt.call(req.with(headers: {**req.headers.except("authorization"), "x-api-key" => api_key}))
end

client = Anthropic::Client.new(api_key: api_key, middleware: send_x_api_key)
```

The guard on the lambda's first line forwards any request without the key untouched, for example one redirected to another origin. `Anthropic::AWSClient` has no `middleware:` argument, so there you pass `request_options: {middleware: send_x_api_key}` with each request.